The Compliance API Activity Feed includes the changes recorded on the Security posture page, the claude.ai page that compares an organization's Claude settings with Anthropic's recommended security controls. An organization that sends the whole feed to its security information and event management (SIEM) system is therefore already receiving those changes. This holds for ingestion of the entire feed, and the Compliance API has to be enabled first.